To judge whether a Claude Cowork pilot is working, Anthropic recommends looking beyond hours saved and asking whether the pilot's early adopters have begun turning their workflows into skills of their own. How many such skills exist when the pilot ends serves as the leading indicator for the next phase, Scale. The guide "Deploying Claude across your organization" refers to these as champion-authored skills and tells organizations to track them.